**Q: Claude Code's Telegram setup needs a bot token. Where do I get one?**

From BotFather, inside Telegram. The Telegram channel for Claude Code (a research preview plugin that pushes messages into your running session) uses a bot that you create yourself:

1. Open BotFather in Telegram and send `/newbot`.
2. Give the bot a display name.
3. Give it a unique username that ends in `bot`.
4. Copy the token that BotFather returns.

Keep that token handy. After you install the Telegram plugin in Claude Code, you pass it to the configure command at the Claude Code prompt:

```
/telegram:configure <token>
```